**The minimum a tunnel stack needs: one named server, listed twice**

At least one MCP server has to be declared for a Claude Enterprise MCP tunnel stack on Docker Compose, and that declaration is called a route. Pick a name made of lowercase letters, digits, and hyphens, so `team-docs2` qualifies and `Team_Docs` does not. Then enter it in two places. The proxy's file, `config/mcp-proxy.yaml`, takes the name and URL under `routes`, as in `docs: http://docs-mcp.example.corp:8080`. The tunnel client's file, `config/tunnel-client.yaml`, takes the name alone under `servers`, as in `- name: docs`.